Priya, a technical writer at a logistics firm, is drafting an internal handbook on how her company administers its Claude organization. Before she outlines the chapter on federated access, she wants to know how many API calls it has to cover and how they are grouped.

The Federation section of the Claude API's beta organization reference answers this with 13 endpoints in three groups:

- **Federation issuers**, five endpoints: create, list, get, update and archive.
- **Federation rules**, five endpoints: create, list, get, update and archive.
- **Federation rule workspaces**, three endpoints: add, list and remove.

Issuer paths begin with `/v1/organizations/federation_issuers`. Rule paths begin with `/v1/organizations/federation_rules`, and the workspace endpoints sit beneath an individual rule's path. Priya can state the credential once for the whole chapter, since all 13 require an OAuth access token with the `org:admin` scope and none accepts an Admin API key.